**How do I add a third-party plugin marketplace to Claude Code, and how do I check that it took?**

In a session, run `/plugin marketplace add` followed by the marketplace's source; `/plugin market` works as a shorter form of `/plugin marketplace`. From your shell, `claude plugin marketplace add` accepts the same sources. A source can be a GitHub repository, a git repository on any host, a local directory or file, or the `https://` URL of a hosted `marketplace.json`:

```text
/plugin marketplace add https://example.com/marketplace.json
```

To verify, run `/plugin` in a Claude Code session and look for the new marketplace on the **Marketplaces** tab.